Two teammates at a logistics startup checked the same commit for vulnerabilities on the same afternoon and got lists that did not fully match. Jonah, the newer of the two, assumed one of them had set something up wrong.

A mismatch like this is expected. Scans by the Claude Security plugin for Claude Code are nondeterministic, meaning two scans of the same code can surface different findings. A single run therefore should not be taken as the full list of what could be found. The plugin's README adds that the same scan finds more over time as models improve, and that running scans regularly builds coverage.

For Jonah's team, the practical step is to repeat scans on a regular basis. Running `/claude-security` opens the menu, where **Scan codebase** covers the whole repository or a scoped part of it.